**I've collected about forty nitpicks on an eval my team uses to choose between two configurations of our Claude API agent. I like being thorough, so I plan to send them all. Any downside?**

There is one: listing every deviation from an ideal eval buries the findings that matter. An eval audit report is most useful when it covers the handful of things that bear on the decision being made, which in your case is the choice between the two configurations.

Go through the forty and keep the ones that affect that choice. Lead with anything likely to make the numbers actively misleading, such as a noise floor larger than the difference your team hopes to detect or a non-deterministic judge. An exhaustive or preachy report makes those items harder to spot.